**Reserving one AWS KMS key for a subset of Claude workspaces**

Suppose an Anthropic organization has five workspaces and only two of them should use a particular AWS KMS key for customer-managed encryption (CMEK). The unchanged setup policy won't do this, since it gives all five access to the key. The fix lives in the key policy itself: an optional condition listing the two permitted workspaces by their compartment IDs. Once that condition is in place, the other three workspaces are unable to use the key.